**Timeline: Claude Code's move to a native binary and faster internals**

**2.1.113.** The Claude Code command-line interface stopped running bundled JavaScript and began spawning a native Claude Code binary. The binary is delivered as a per-platform optional dependency. In the same release, the Bash tool, through which Claude Code runs shell commands, changed how it displayed one kind of input: when the first line of a multi-line command is a comment, the transcript shows the whole command. Anthropic's changelog says this closed a UI-spoofing vector.

**2.1.116.** The download location moved. Claude Code and its installer switched to

```
https://downloads.claude.ai/claude-code-releases
```

and left the earlier Google Cloud Storage address on `storage.googleapis.com`. This release also sped up `/resume`, the command that reopens an earlier session. Anthropic reported it as significantly faster on large sessions, by up to 67% on sessions of 40MB or more.

**2.1.117.** Native builds on macOS and Linux dropped the `Glob` and `Grep` tools in favour of embedded `bfs` and `ugrep`, which are reached through the Bash tool. The stated benefit was faster searches without a separate tool round-trip. Windows builds and npm-installed builds were left as they were. Work on resuming continued as well: the `/resume` command started offering to summarize a stale, large session before re-reading it, which matched what the `--resume` flag already did.